`@$1` is a combination of two Claude Code slash command features: the `@` file reference, which includes a file's contents, and `$1`, the first positional argument. Together they pull in the contents of whichever file path the user passes to the command. The command-development skill in Anthropic's plugin-dev toolkit illustrates it with a documentation command:

```markdown
---
description: Document file
argument-hint: [file-path]
---

Generate documentation for @$1
```

The `argument-hint` value `[file-path]` documents that the expected argument is a path.